An unknown certificate or token, meaning one that no cluster or host uses and no Owner recognizes, triggers the full compromise response for a Claude Enterprise MCP tunnel. The Owner normally revokes it. Certificates stay unrevoked under one exception: an extra certificate authority (CA) case holds, such as an unfinished replacement, a running proxy might still serve that CA, and its fingerprint isn't on record. Revoked or not, you go on to respond to a compromised tunnel.